**Sana from Workday: available today compared with planned for later**

The Claude marketplace page claude.com/marketplace/plugins/workday lists Sana from Workday, a plugin that connects Claude to Sana and brings Workday agents, data and actions into Claude. The listing separates what the connector offers now from what it is built to support over time.

| | Available today | Over time |
|---|---|---|
| Scope | HR and finance self-service | Broader agent capabilities |
| Kind of work | Employee tasks done without leaving Claude | Includes more specialized and multi-step work |
| How the listing words it | "available today" | "built to support" |

The first column has concrete examples. The listing says that employees can check pay or time off, find policy answers, submit expenses and manage supported approvals, all while staying in Claude. The word "supported" limits the last item to the approvals that the connector handles.

The second column is a statement about design. The listing says the connector is built to support broader agent capabilities over time, and it names more specialized work and multi-step work as part of that broader set. It presents these as future additions, while HR and finance self-service is the present offering.

One condition qualifies the first column for any particular customer: available capabilities depend on the organization's entitlements and configuration. An employee task named in the listing is available only so far as those two things allow.